A short response for a Claude workspace doesn't mean that few rate limits apply to it. What comes back by default is the list of values set on the workspace, and everything else is inherited from the organization without being shown. A proxy that needs the inherited numbers alongside the overrides sends `include_inherited=true` to the Rate Limits API workspace endpoint, `/v1/organizations/workspaces/{workspace_id}/rate_limits`, using Admin API credentials.